**Immersive Zoom App: which call turns Layers mode on, and which turns it off?**

Two Zoom Apps SDK methods handle this in the Layers API example from the partner-built Zoom plugin's in-meeting apps guide (anthropics/knowledge-work-plugins). Calling `zoomSdk.runRenderingContext` with `view` set to `'immersive'` enters Layers mode, the mode used for immersive experiences inside a meeting. Calling `zoomSdk.clearRenderingContext()` leaves it. Both calls are awaited, and the example lists both method names as capabilities in `zoomSdk.config()` beforehand. The exit call sits inside a small helper named `exitLayers`:

```javascript
// Start Layers mode
await zoomSdk.runRenderingContext({
  view: 'immersive'
});

// Stop Layers mode
async function exitLayers() {
  await zoomSdk.clearRenderingContext();
}
```